**The session details panel in Claude Desktop**

The session details panel belongs to the Code tab of the Claude Desktop app, which is where Claude Code runs in Desktop. It is a set of cards placed beside the chat. The cards show where the session runs, what the session changed, and what it is running. A session is one Code tab conversation with its own chat history. The panel appears after you start a session, and it shows only while the chat is wide enough for it.